An executor model that wants strategic guidance from a stronger model does not have to summarize its work or fill in arguments. Its task, each tool call it made and each result it received are sent along automatically. This is how the Claude API's beta advisor tool works, and Anthropic's suggested system prompts write the call as `advisor()` to tell the executor that it accepts no parameters.